Pleased with the overnight production report, a continuous-improvement engineer proposes putting more of the plant's Claude workflows on a nightly timer. She checks whether the design allows it.

It does not. The scheduling document of Claude for Manufacturing, a plugin in Anthropic's claude-plugins-official repository, says that no chain in the build other than Chain 3 should ever be scheduled. Chain 3 is the one that rewrites the morning report.

The reason lies in approval gates, the pauses where a person approves before anything is changed. Chain 3 writes to no system of record. It reads and produces a page. It is the only chain with no approval gate, and the document says that is precisely why it is the only one that may run unattended. The document describes the approval-gate posture as what makes unattended running safe at all.